**First step when leaving Claude Mythos 5.1**

Before anyone edits a model ID, there is an access question to settle: can this organization use the newer model? Anthropic offers a counterpart to Claude Fable 5.2 for organizations it has verified through programs such as the Cyber Verification Program, and access to it should be confirmed ahead of the switch. That counterpart, the upgrade target for `claude-mythos-5-1` code, is Claude Mythos 5.2.